**Briefing: the debugging prompt in the re:Invent 2025 coding agent demo**

*What it is.* "Debugging Guide for Autonomous Development" is a prompt file, `prompts/DEBUGGING_GUIDE.md`, in anthropics/riv2025-long-horizon-coding-agent-demo on GitHub. The repository contains an autonomous agent that turns GitHub issues into full-stack applications with the Claude Agent SDK and AWS Bedrock AgentCore.

*Status.* The repository is archived. It was built for the AWS re:Invent 2025 demo, is no longer maintained, and is provided as-is for reference.

*Structure.* The guide's Systematic Debugging Framework runs to seven steps. The agent starts by stopping to analyze with the Think tool, then moves to root cause analysis and to debugging by problem type. Steps 4 and 5 cover the console.log strategy and a set of common issues and solutions. The 15-Minute Rule and verification after fixes close the sequence.

*Step 6, for when progress stops.* After 15 minutes stuck, the agent does three things. It runs a Think tool checkpoint on its assumptions, on what it hasn't checked, on whether the problem can be simplified and on whether to try a different approach. It saves its work with `git add .` and `git commit -m "WIP: Debugging [issue]"`. It also considers a different implementation, a simpler solution or a temporary workaround.

*Step 7, for when a fix seems done.* The agent is told never to assume that a fix worked. Debug logs are removed or commented out, the specific issue is tested, then related functionality. The agent checks for side effects, runs integration tests and commits the working solution.

Both steps involve a commit: step 6 records work in progress, and step 7 records a solution that has been through the checks.